**The `Email` type**

`Email` is the TypeScript interface for the messages that listener handlers receive in the email-agent demo of Anthropic's claude-agent-sdk-demos repository; a listener is an event-driven script and the handler is its async function. The type has six string fields, two boolean fields and one optional array of labels. `date` is one of the strings.

```typescript
export interface Email {
  messageId: string;
  from: string;
  to: string;
  subject: string;
  body: string;
  date: string;
  isRead: boolean;
  hasAttachments: boolean;
  labels?: string[];
}
```